Spend caps and spend limits on Claude Platform on AWS are approximate stops. A spend cap comes with the organization's usage tier, and a spend limit is a lower monthly amount that an admin sets. Both are checked against spend calculated at list prices, a figure that can take about 2 hours to reflect recent usage. Requests can therefore keep succeeding after usage has passed the cap or limit, and you are billed for the overshoot.